**Q: For my Claude migration cost search, I planned to run everything, then count any configuration matching the baseline's average as a pass. Reasonable?**

That is the approach to avoid. The quality floor, the score a model-and-effort cell must reach, should be pre-registered before round 1, with its rationale written down. The baseline's best repeat is one example of a suitable floor. A baseline mean read after the results are in is not.

One measured migration deliberately registered its floor above the baseline mean. The reasoning was that a single-repeat score at or slightly under that mean is as likely to be below baseline as level with it, so it cannot be admitted as evidence of parity.